Preserved thinking is the Claude API behavior under which a `thinking` block remains valid only as long as its prefix is unchanged. That prefix has three parts: the `system` prompt, the `tools`, and the messages positioned before the block. All three have to stay the same. The `claude-api` skill's `/claude-api preserved-thinking-migration` subcommand finds and fixes code that edits them.